**Review checklist for a pull request to anthropic-sdk-typescript**

These checks come from the rules in CLAUDE.md, the contributor guide of the repository that holds the Anthropic TypeScript SDK.

1. **The changelog line is in the right file.** The repository has one `CHANGELOG.md` per package. A pull request adds its line to the changelog of the package that it changes.
2. **Public type changes are described twice.** The description appears in the doc comment and again in the changelog line.
3. **Shadowing unions match the spec.** A hand-written union that shadows a generated one, such as `TracksToolInput`, has to be updated whenever the spec adds a member.
4. **Vendored code is documented.** The file `src/_vendor/<name>/README.md` states the origin of the vendored code and what changed locally.
5. **Tests stay off real endpoints by default.** The repository's tests use the mock server, a mocked `fetch` or recorded fixtures. A test that does call a real endpoint is skipped unless `ANTHROPIC_LIVE=1` is set, and `packages/google-cloud-sdk/tests/live.test.ts` is an existing example.
6. **Any `knownFailure` mark is justified.** The ecosystem tests, started with `pnpm test:ecosystem`, run `ecosystem-tests/cli.mts` against real runtimes and bundlers. Deno, Bun, Cloudflare Workers, edge, browsers and TypeScript 5.0 are among them. A project may be marked `knownFailure` only when its fix is already tracked.